**Zapier for Customer Support: an overview**

Zapier for Customer Support is a plugin listed in the Claude marketplace, at claude.com/marketplace/plugins/zapier-for-customer-support. Its purpose is working the support queue, meaning the set of customer tickets that a support team has to answer. The listing names five places where it can work that queue: Zendesk, Freshdesk, Help Scout, Intercom and Front.

**Tickets and replies**

Three of the plugin's listed abilities deal directly with tickets. It finds tickets, it reads their history, and it drafts replies. The listing attaches a condition to the last of these in its own wording: "draft replies for agent approval." What the plugin produces is therefore a proposed answer, written for a support agent to approve.

**Customer records**

A ticket does not always hold everything needed to answer it, and the plugin can also look up information about the customer in other products. The listing pairs each of three products with one kind of record:

| Product | What the plugin looks up |
|---|---|
| Recharge | the customer's subscription |
| ShipStation | the customer's shipment |
| Vitally | the customer's account |

**Two groups of names**

The product names above play different roles. Zendesk, Freshdesk, Help Scout, Intercom and Front are where the support queue is worked, which covers finding tickets, reading their history and drafting replies. Recharge, ShipStation and Vitally are lookup sources, named in the listing for the customer's subscription, shipment and account respectively.